During triage, Claude has to read the new issue, look for similar ones, and learn which labels exist. The issue triage workflow in the Claude Code Action solutions guide (anthropics/claude-code-action, `docs/solutions.md`) covers these three needs with one command each: viewing an issue by number, searching issues with a quoted query, and listing labels. All three go through a single script in the repository, `./scripts/gh.sh`.

```bash
./scripts/gh.sh issue view [number]
./scripts/gh.sh search issues "query"
./scripts/gh.sh label list
```